# Reference: bookkeeping files in a `/math-proof:siege` run directory

The `/math-proof:siege` skill of the math-proof plugin (anthropics/claude-plugins-official) keeps its work in one run directory, written DIR. In the names below, `{Q}` is the stem of a query file, the question a worker sub-agent answers, for example `round2_q1`.

| File | Meaning |
|---|---|
| `{Q}.answer.md` | A finished answer. The bookkeeping script moves unfinished files away so the name always means this. |
| `{Q}.partial.md` | Work a worker began but never finished; the script reports the query as "partial". |
| `{Q}.partial.prev.md` | Appears when a query is cut off twice. The query remains partial, the longer unfinished file becomes `{Q}.partial.md`, and the other is kept under this name. |
| `extra_q{k}.md` | An extra query from the judge, when a draft or refine brief allows one. At most 3 may be written at a time, on the next unused numbers, and 10 per run; `extra_q10.md` closes the budget. |

**`index.md`** holds a single line per query, shaped "{Q} | status | abstract". The abstract is the opening 300 characters of the worker's reply, not of its answer file, flattened by replacing newlines with spaces. A re-run adds " | re-run: status | abstract" to that same line, and its status overrides the first.

**`state.md`** is rewritten by the orchestrating session after every step. It lists the protocol, settings, current phase, attempt counters and a log that grows by one line per step. Each round's plan line notes the wave cap, and each wave's line notes the worker type and the last TOTAL line, as in the skill's example:

```
cap 10, math-proof-worker-deep ×9, answered 8, partial 1, no answer 0
```

The skill calls `state.md` Claude's only memory if the conversation is compacted.